**Five misconceptions about building support chat on Claude**

*"A support chatbot does one job."* One customer conversation holds several different tasks, including answering questions, retrieving information and acting on requests. Anthropic's customer support agent guide has you list every task you want Claude to perform before building, so that each can be prompted for and evaluated.

*"Claude will already have our product details."* Providing product information, such as what a policy covers for electric vehicles, requires the necessary information to be in Claude's context. A RAG (retrieval-augmented generation) integration might be necessary for that reason.

*"Each language needs its own bot."* Claude can hold conversations in over 200 languages without separate chatbots or extensive translation processes per language. Scalable multilingual support is one of three considerations for choosing Claude over other LLMs. The other two are natural, nuanced, context-aware conversation and the handling of complex, open-ended queries without scripted replies or extensive programming of utterance permutations.

*"Automation leaves human agents with nothing to do."* The aim is to automate portions of the process. When Claude efficiently handles a large number of similar questions, human agents are freed for more complex issues. A 24/7 availability requirement and sudden peaks in volume, which Claude can handle without extra hiring and training, are further signs that automation fits.

*"Writing sample dialogue adds nothing to the outline."* An outline of who does what is the starting point, but you might find it useful to write the actual words for your own use case. Real wording gives you a sense of the ideal tone, response length and level of detail you want Claude to have.